The `anthropics/anthropic` Terraform provider (beta) signs in first and plans second, and the credential it signs in with decides which workspace it acts in. A workspace that the same run is about to create therefore can't be the one where that run manages Managed Agents resources such as agents and environments. Divide the work between two configurations. One creates the workspace, and the other holds the Managed Agents resources and runs with a credential for the new workspace.